Search volume, cost per click (CPC), difficulty, intent and keyword ideas can be brought into Claude from any of five providers: Google Ads Keyword Planner, Microsoft Ads, Semrush, Ahrefs or DataForSEO. The listing in the Claude marketplace attributes this data pull to Markifact's Keyword Research MCP, the component behind the plugin called Keyword Research by Markifact.